Workload Identity Federation (WIF), when paired with Okta, gives a workload a short-lived Anthropic access token for Claude API calls. Okta first issues a signed JSON Web Token (JWT) to a service application by way of the OAuth 2.0 `client_credentials` grant, and the workload trades that JWT with Anthropic for the access token. The workload therefore has two connectivity requirements: it must be able to request a token from Okta's `/v1/token` endpoint, and it must be able to reach `api.anthropic.com`.